A privacy policy that no longer matches practice can be caught in two ways: by looking back over work already saved, or by checking a plan before it starts. The first means going through stored privacy impact assessments, data processing agreement reviews and triage results each week to spot drift. The second means asking directly about a new practice under consideration. Both routes are offered by policy-monitor, a skill that Anthropic ships in the privacy-legal (Privacy Counsel) plugin of its anthropics/claude-for-legal repository on GitHub.